**Signed in through the browser, now working in the terminal**

Mei, a data analyst, signed in to her team's remote MCP (Model Context Protocol) server through the web version of the MCP Inspector this morning. Now she wants to script a few calls from a terminal on the same laptop, and she has been about to copy the token into a header by hand.

The MCP Inspector CLI flag `--use-stored-auth` removes that step. It reuses a token that the web Inspector already obtained on the same machine, and it refreshes the token first when a refresh token is stored. Because the lookup is done by URL, the flag requires `--server-url`.

```bash
mcp-inspector --cli --server-url https://api.example.com/mcp --transport http \
  --use-stored-auth --method tools/list
```

The flag injects a plain bearer token, so the CLI refuses to combine it with `--dpop`.